**On-call runbook: the spend limit sync job is failing**

*Service:* a scheduled job that pages through `GET /v1/organizations/spend_limits/effective` and `GET /v1/organizations/spend_limit_increase_requests` in the Claude Enterprise Spend Limits API.

**Step 1. Capture the response body.** Errors follow the standard Claude API error shape. Copy the `request_id` into the ticket now, because support will need it quoted.

**Step 2. Check the headers.** Each request has to send `anthropic-version`, along with the Enterprise Admin API key in `x-api-key`. The SDK and the `ant` CLI add the version header automatically; hand-built HTTP calls must set it.

**Step 3. If the status is 429 Too Many Requests,** the organization went over 60 requests per minute. That allowance is per organization and is shared by all eight spend limit and increase request endpoints, so an approval tool or a colleague's script counts against it too. Find out what else is running and slow the callers down.

**Step 4. If the status is 400 with "cursor does not match current query parameters",** the job passed an old cursor after `user_ids[]`, `period[]`, `status[]` or `actor_ids[]` changed. A common setup for this is a saved cursor that survives a configuration edit. Cursors are bound to the filters that issued them. Discard the saved cursor and restart from the first page.

**Step 5. If the job succeeds but rows are missing,** inspect the loop. One request returns up to `limit` rows. The job must send the opaque `next_page` value back unchanged as `page` and continue until `next_page` is `null`.